`domain` is a read-only string attribute of `anthropic_beta_tunnel`, the resource for MCP tunnels in the Anthropic Terraform provider. It holds the hostname that Anthropic assigns to the tunnel, so it is not set in configuration. MCP server URLs whose host is a subdomain of this value go through the tunnel. The hostname is globally unique and is never reused, even after the tunnel is archived.